**Two conditions that hide compacted history**

Imagine a client compacts a long local session and resends history containing assistant messages. In a Claude Enterprise organization with a finite retention period, the Compliance API transcript omits that resent content up to and including the final assistant message in it. Readers see the user messages that come afterward, then the remainder of the session. Without both conditions, the transcript simply carries on with what the client sent. The rewrite point and the omission are each flagged by a `synthetic_marker` record, a message the endpoint generates.